**Case study: one afternoon, one prompt change for Claude Opus 5.6**

Dana maintains a travel-planning service that calls the Claude API directly and had been running on Claude Opus 5.5. After pointing it at `claude-opus-5-6`, she left every prompt in place and read through test transcripts. That is the recommended order: prompts from Claude Opus 5.5 are kept, and they change only where a behavior described in the Prompting Claude Opus 5.6 guide actually appears. Had her prompts dated from an earlier model, Prompting Claude Opus 5.5 would have been the first thing to read.

One problem turned up. After a fare lookup returns, her service inserts a system message into the conversation with an extra instruction, and in several transcripts Claude Opus 5.6 ignored it. The pattern for a system message that follows tool results and gets ignored is to open it with an introductory line.

To make the edit, she opened Claude Code in the service's repository and ran its `/claude-api` command:

```text
/claude-api update my prompts for claude-opus-5-6 using https://platform.claude.com/docs/en/build-with-claude/prompt-engineering/prompting-claude-opus-5-6. Only fix behavior that I confirm.
```

She confirmed only the ignored system message, since it was the single behavior she had observed.

A colleague asked whether the team should also copy the suggested Claude Opus 5.6 prompt text into Claude Code. Dana said there was no need. Claude Code builds its own requests and prompts, and the patterns are meant for applications like theirs that call the API directly. In this workflow Claude Code was the editing tool, and the travel service's prompts were the thing being edited.